The `references/` directory of a skill holds documentation meant to be loaded into context as needed, to inform Claude's process and thinking. That is how the skill-development skill in Anthropic's plugin-dev toolkit describes it for Claude Code plugins. Listed use cases are database schemas, API documentation, domain knowledge, company policies and detailed workflow guides. According to the guidance, reference files keep `SKILL.md`, the skill's required main file, lean, because they are loaded only when Claude determines they are needed.